cURL can reach the Claude API on the strength of a browser sign-in alone, with no API key created. After `ant auth login` completes, the `ant` CLI can print the access token from that sign-in, and the token goes into the request's `Authorization` header as a bearer token:

```bash
-H "Authorization: Bearer $(ant auth print-credentials --access-token)"
```

The part inside `$(...)` does the printing. That command is `ant auth print-credentials --access-token`.